`allowNestedUserNamespaces: true` is the cure in Anthropic Sandbox Runtime (srt) on Linux for programs that sandbox themselves with user namespaces, which srt blocks by default. Without it, Chromium's and Electron's namespace sandbox, rootless podman and buildah, a nested bubblewrap or `srt`, and `unshare -r` in a build script fail with `EPERM`. A root caller's command also loses `unshare -m`, `nsenter` and `ip netns exec`. The price of the option is that `denyWrite` and the mandatory denies must be treated as not holding against any command run under it.